**Q: We run a handful of EV charging sites on Monta. I assumed the Monta plugin for Claude only looks things up. Is that all it does?**

No, it goes beyond lookups. The Claude marketplace listing for the Monta plugin describes five kinds of work. You can list sites and charge points. You can inspect charges along with their cost breakdowns. You can pull charger reports and utilisation reports. You can investigate charging sessions that failed or got stuck. The last item is management: according to the listing, the plugin lets you manage teams, price groups and webhooks. All of this runs through the Monta API, which Claude reaches by way of Monta's hosted MCP server.